**Q: Can one remote session message another, and would I see which session sent it in the Compliance API transcript?**

Such messages appear with a `delivery` object of `type` `session_notice` in the response of the Claude Compliance API's Retrieve remote session messages endpoint. That type covers a notice from another remote session or from the server.

Two fields describe it. `notice_class` gives the kind of notice, for example `session_message`. `sender_session_id` holds the identifier of the sending remote session, which carries the prefix `cse_`.

You will not always get a sender. `sender_session_id` is null when the server recorded none, and also when the recorded sender is not a session identifier.